Activity for a Claude Enterprise organization's members is delivered in pages by the Claude API, using cursor-based pagination. Each response from List User Activity (`GET /v1/organizations/analytics/users`, beta, requiring the `read:analytics` scope) places its rows in an array called `data`. To learn whether more rows are waiting, a client checks the cursor returned beside that array: a string points to a further page, while null marks the end of the results. The cursor is opaque, and its field name is `next_page`.